The analytics team keeps pasting query results and ticket text into Slack so that Claude has something to work with. Omar, who administers the company's tools, wants Claude to reach the data warehouse directly from the analytics channel, without opening it up in every other channel.

Claude Tag, which runs Claude in Slack on Team and Enterprise plans, gains reach through Claude Tag connectors, plugins, and skills. These extend it to repositories, ticketing systems, data warehouses, and custom tools. Configuring them takes an Owner or a Claude Tag admin, so Omar needs one of those roles. Each can be set for all of Slack, for one workspace, or for one channel. He can scope the warehouse to the analytics channel and the ticketing system to the whole workspace. Members can check by asking `@Claude what can you access from this channel?`